**Q: Native Zoom Video SDK clients join, Unity build doesn't. What now?**

Look at the wrapper. The Video SDK Token Contract Test Spec, which ships with the partner-built Zoom plugin in Anthropic's knowledge-work-plugins repository, labels this symptom `works native, fails Unity` in its failure diagnostics. The step it gives is to validate that the wrapper supports the same join and token expectation for this version.

The check is tied to the version in use, so confirm support for that specific version. The spec defines one backend token contract for Android, iOS, macOS and Unity clients alike, and this diagnostic asks whether the wrapper on the Unity side expects the same join and token behavior as the native clients that are working.